The Claude marketplace listing for ALL Accor, a plugin for searching and booking Accor hotels, sorts Accor's brands into four types of stay. It pairs ibis and ibis Styles with a practical city break, and Novotel and Mercure with a comfortable stay. Mama Shelter, JO&JOE, Tribe and 25hours are its brands for a lifestyle experience. For a luxury escape, it names Sofitel, Fairmont, Raffles, Orient Express and Banyan Tree.